Priya manages operations at a small architecture firm on a Claude Team plan. Each morning she asks Claude to look through her work email and shared documents, and then she does the follow-up herself by hand. She wants to know whether Claude can carry out some of those steps instead of only finding things.

Claude's Microsoft 365 connector, the link between Claude and an organization's Microsoft 365 services, can now write as well as read and search. When its write tools are turned on, Claude can act: for example, it can send email, manage calendar events and update files in OneDrive and SharePoint. The feature is for Team and Enterprise accounts, so Priya's plan qualifies. Before she can use it, a Microsoft Entra administrator has to consent to the updated permission set, and an admin has to turn the tools on for her organization.